An engineering manager started setting up a work assistant in Claude last week, got interrupted halfway, and never finished. Since then her team has adopted another tool she would like to link, and one earlier attempt simply refused to connect.

All three problems go to the same command in the Unpaid Intern plugin from the Claude marketplace:

```
/connect
```

The plugin's listing gives `/connect` three jobs: connect another work tool, pick up where setup left off, or fix one that won't connect. She can run it to resume the interrupted setup, again to add the new tool, and again to sort out the failing one. The listing names mail, chat, calendar and tracker among the tools the plugin can optionally read live.